**Why a timestamp in the system prompt removes cache savings**

When a Claude API system prompt opens with the current time or a per-request ID, no two requests begin with the same text, and none of them matches what an earlier one wrote to the cache. The remedy is an ordering change: unchanging material leads, a `cache_control` marker closes it, and the values that differ go afterward, in the latest user message. That marker is an explicit cache breakpoint, and the layout keeps the prompt caching prefix identical. A Python example:

```python
system = [{"type": "text", "text": instructions, "cache_control": {"type": "ephemeral"}}]
messages = history + [{"role": "user", "content": f"(time {now}) {question}"}]
```